A chess-coaching site wants a second Kubernetes link to Claude, this one for its puzzle generator. One developer would paste the original install command unchanged. Another would call the release `puzzles`. The first link is live under the name `mcp-tunnel`.

Both ideas cause trouble for the MCP tunnel stack in Claude Enterprise. Reusing `mcp-tunnel` can replace the stack that is already running, so leave that install alone. A Helm release name that lacks `mcp-tunnel` has a different effect: the Deployment, Secret, and Job names then begin with `<release-name>-mcp-tunnel`, here `puzzles-mcp-tunnel`, and the commands in Anthropic's setup instructions don't find them.

A name such as `mcp-tunnel-3` avoids both problems, since it differs from the existing name and still contains `mcp-tunnel`. Use it in place of `mcp-tunnel` in every step and command for the new install only.